**Q: I heard Claude Haiku 5.5 gained something for working with a browser. Does that force any rework when I upgrade from Claude Haiku 4.5?**

What you heard about is the browser use tool, a new capability on Claude Haiku 5.5 compared with Claude Haiku 4.5. It requires no change to existing code, so it needs no line on your upgrade checklist.

Keep it separate in your mind from `computer_20250124`, which does need attention. That tool returns an error on Claude Haiku 5.5 and has to be replaced with `computer_toolset_20260801` (on Amazon Bedrock, `computer_20251124` also works). The browser use tool is an addition with no required action, while the `computer_20250124` change is a breaking one.